A municipal library's book-recommendation tool still runs on an older Claude model with its original prompt. The budget is shrinking, and the developer has been told to move to a current model and spend less without making the recommendations worse. The librarians maintain a scored set of reader requests with approved answers.

This situation fits an eval-driven cost-reduction search. The procedure is meant for a Claude-powered app whose central goal is lower cost at equal-or-better quality, typically during a migration from an older model and prompt to a current one. It assumes an eval to measure quality against, and the librarians' scored set fills that role. The search begins with a prompt-caching health check.

If no such scored set existed, the developer would use the no-eval cost checklist instead: caching, input trim, agent-loop hygiene, output, batch, effort, and model last.